MCP Tunnels, in private beta, protects the connection between Claude and private MCP servers with three independent layers. The outer layer is mTLS (mutual TLS) between Anthropic and Cloudflare, with IP validation. The inner layer is TLS that encrypts payloads end-to-end from Anthropic's backend to the customer's MCP Gateway, the Anthropic-provided component deployed in the customer's network. This inner layer is designed so that Cloudflare cannot read MCP payloads. The third layer is OAuth authentication at the application layer on each MCP server.